# Self-test: predict how a Claude model treats thinking settings

Each item describes a raw HTTP request to the Claude Messages API. The `thinking` field sets the thinking mode, and `output_config.effort` sets the effort level. Predict the outcome before reading the answer.

**1. A request to Claude Sonnet 5.6 contains no `thinking` key. Does the model think?**
It does. Leaving the field out gives adaptive thinking, the same as sending `{"type": "adaptive"}`. Claude Opus 5, Claude Opus 5.5 and Claude Opus 5.6 treat the omission the same way.

**2. The same body goes to Claude Opus 4.7. What changes?**
No thinking happens. For Opus 4.7 and Opus 4.8, an absent `thinking` field means thinking is off.

**3. Claude Opus 5 receives `"thinking": {"type": "disabled"}` with effort `max`.**
The API returns a 400. Opus 5 allows disabled thinking only at effort `high` or lower, so `xhigh` fails too.

**4. Claude Opus 5.5 receives `{"type": "disabled"}` with effort `medium`.**
This is also a 400. Thinking is always on for Opus 5.5, Opus 5.6 and Sonnet 5.6, and no effort level makes `disabled` valid.

**5. Neither Claude Opus 5 nor Claude Opus 5.6 is given an effort. Which values apply?**
Opus 5 uses `high`. Opus 5.6 uses `medium`, as do Sonnet 5.6 and Opus 5.5. Effort is the depth control on those three models, because a thinking budget gets a 400.

**6. A model older than Opus 4.6 and Sonnet 4.6 gets `"max_tokens": 2000` and `"thinking": {"type": "enabled", "budget_tokens": 2000}`. Is it valid?**
It is not. The shape is right for older models and the value clears the minimum of 1024, but `budget_tokens` must be strictly less than `max_tokens`.